Required beta headers for threshold compaction come to exactly one: `compact-2026-01-12`. It is listed against the Messages API and against no other API. Threshold compaction is the Claude Platform beta that replaces older conversation content with a summary when input tokens hit a configured trigger. Managed Agents also compacts a session's conversation history, with compaction always on, but `compact-2026-01-12` is not listed as a required header for Managed Agents.